Hiro maintains build scripts for a small agency. A client's React Native app, which uses the Zoom Video SDK, has to be started on Android from a terminal script, and he wants to know what the shell needs beforehand.

The answer appears in the React Native Video SDK setup guide of the Zoom plugin, a partner-built plugin in Anthropic's knowledge-work-plugins GitHub repository. For shell-driven runs, it says to export or set the Android environment variables before running `react-native run-android`. It lists three items:

- `ANDROID_HOME`
- `ANDROID_SDK_ROOT`
- `PATH`, which must include `platform-tools`

Order matters, since the guide puts the variables ahead of the command. Hiro therefore sets all three near the top of his script and calls `react-native run-android` afterwards. The same step of the guide also asks that `android/local.properties` point to the SDK directory through `sdk.dir`, so he checks that file too.